**What a stdio MCP server finds in its environment under Claude Code**

An MCP server that Claude Code runs as a stdio subprocess could read two extra environment variables once version 2.1.154 was released on May 28, 2026. One carried the session's ID, and the other was a marker with the fixed value `1`. Their names were `CLAUDE_CODE_SESSION_ID` and `CLAUDECODE`, the second arriving in this form:

```text
CLAUDECODE=1
```